Filtering 125M+ cells by type, tissue or disease, then loading expression matrices into scanpy or PyTorch, is handled by `cellxgene-census`, which queries the CZ CELLxGENE Census. A question about one gene's expression across mouse immune cell populations goes to ImmGen through `immgen-database`. Gene expression, connectivity or spatial transcriptomics across mouse and human brain regions comes from the Allen Brain Atlas through `allen-brain-database`. Together these are the expression and single-cell skills that Anthropic ships, for use when enabled, in Claude Science.